**Good finance use cases for a lone Claude agent?**

Anthropic's financial services guide to building autonomous AI agents lists three for what it calls the single-agent deployment model: investment research support, compliance checking and customer inquiry handling. That model is an architecture pattern, among those the guide offers to financial institutions implementing Claude in Bedrock, in which the deployment focuses on one specific use case. The guide recommends it for an institution's first production agent and advises beginning there so that value is proven before the institution scales. A firm following that advice might choose customer inquiry handling alone as its first project.